Owen, an architect's assistant, wants to save a floor plan from a Jira Cloud ticket to his laptop with curl, and to check how large a file he may upload in return.

The jira-api skill in Anthropic's claude-tag-plugins repository lists `GET /rest/api/3/attachment/content/{id}` for the raw bytes. It answers with a 303 redirect, so curl needs `-L` to follow it to the file (`${JIRA_BASE}` is the site URL):

```
curl -L -u "email:api_token" \
  "${JIRA_BASE}/rest/api/3/attachment/content/{id}" > plan.png
```

For the size limit, `GET /rest/api/3/attachment/meta` returns the global attachment settings: the maximum size and whether attachments are enabled. `GET /rest/api/3/attachment/{id}` reads one attachment's metadata, and `DELETE` on that path removes it. A small preview is at `GET /rest/api/3/attachment/thumbnail/{id}`, which works for images only.